**Q: Our CI pipeline uploads a sample PDF to Claude's file storage, asks one question about it, then removes it. That happens about fifty times a day. Which of those steps costs money?**

Only the question does. Claude Files API pricing has two halves. File management is free, and that covers the upload at the start of your run, the delete at the end, and any listing of files in between. Billing begins when a Messages API request uses the file: its content is charged as input tokens.

Fifty runs therefore means fifty messages whose input includes the PDF's content. To trim the bill, send fewer messages that reference the file. Skipping the upload or the cleanup saves nothing, because neither one is charged.